A release manager at an accounting software company keeps a table of which revision of each Skill went live, using a Unix timestamp as the key. On a newer Java client, the accessor that supplied the timestamp has disappeared.

The change came in version 2.59.0 (2026-08-27) of the Anthropic Java SDK, which moved the beta Skills service, `client.beta().skills()`, to the generally available shapes. Beta skill versions became `BetaSkillVersion` and `BetaDeletedSkillVersion`, replacing the `Version*Response` classes. The Unix-timestamp `version()` field was removed, and a `BetaSkillVersion` became addressed by its `id()`, a value of the form `skver_…`.

To fix the table, he keys each row on `id()` from the `BetaSkillVersion` and uses that `skver_…` value whenever his code addresses a version. Variables typed as a `Version*Response` class change to one of the two new classes.